**How to change toolset code in anthropic-sdk-typescript without an Important review finding**

REVIEW.md in the anthropics/anthropic-sdk-typescript repository lists what reviewers report as Important, alongside functional bugs. These steps apply its rules to work on the SDK's toolset code in `src/lib/internal/toolsets/`.

1. **Give a new failure its own class.** Each SDK-defined toolset failure has a subclass in `src/lib/internal/toolsets/errors.ts`. Throwing a new one as a plain `ToolError` or `ToolsetUsageError` gets reported, and so does building it with a helper function instead of its own class.

2. **Keep family-specific code out of the core.** In `src/lib/internal/toolsets/core.ts`, reviewers flag a branch on one toolset family and an option that only one family reads. Put that code in the family's own class or options type.

3. **Use the existing utilities.** `promiseWithResolvers` comes from `src/internal/utils/promise.ts`, and the `Simplify` type comes from `src/lib/internal/types.ts`. A local copy of either is an Important finding.

4. **Look for duplicates before fixing.** Where logic exists more than once, a fix made to only one copy is reported.

5. **Add a test that shows the change.** A behavior change needs a test that fails before it and passes after it. Without one, the change is flagged.

6. **Guard hand-written lists.** If you write out fields, variants or names that generated code also carries, and a missed member would cause a bug, include a tripwire test. The list is reported when that test is absent.

Steps 1 to 3 come from the rules for this repository's hand-written code, and steps 4 to 6 from the general Important list.